A hospital pharmacist who codes in her spare time wants to try building a small tool on top of Claude, and she learns best from working examples she can run and change. The place to look is Claude Cookbooks, the GitHub repository anthropics/claude-cookbooks. It is a collection of Jupyter notebooks and Python examples for building with the Claude API.

The repository's README describes its contents as code and guides with copy-able snippets that developers can integrate into their own projects. To make the most of the examples, she needs a Claude API key. The code is primarily written in Python, though the README notes that the concepts can be adapted to any programming language that supports interaction with the Claude API. For someone new to the API, it recommends starting with the Claude API Fundamentals course.